Tomás builds the website for a conference. He turned on the headers for HD Zoom video, and the sponsor logos, loaded from other domains, disappeared. The Zoom plugin's SharedArrayBuffer guide names the cause: `Cross-Origin-Embedder-Policy: require-corp`, one of the headers that enable cross-origin isolation for SharedArrayBuffer, blocks third-party resources that lack CORS headers. The guide offers two fixes. One is to use `credentialless` instead of `require-corp`, which it describes as more compatible with third-party content:

```
Cross-Origin-Opener-Policy: same-origin
Cross-Origin-Embedder-Policy: credentialless
```

The other is to add `crossorigin="anonymous"` to the external resources, such as `<img>` tags:

```html
<img src="https://example.com/image.jpg" crossorigin="anonymous">
```